Claude is first told what a tool accepts, then asks for it to be run, then your code runs, and finally the output travels back to Claude. In tool use between your server and Claude on Amazon Bedrock, each of those four moments has a matching piece of code. In sequence, they are the JSON schema, the ToolUse part, the tool function and the ToolResult part.